**My executor model is already strong. Is adding an advisor still worth it?**

*I've read the pitch about saving money, and I'm wondering whether it holds when the two models are close in ability.*

Expect a smaller payoff. Claude's advisor tool (beta) lets the executor, the faster and cheaper model doing the task, consult a higher-intelligence advisor model mid-generation. The economic argument is that you get close to the quality of running the advisor model alone, while the bulk of the tokens are generated at the executor's rates. That benefit shrinks as the executor's own capability approaches the advisor's. Outcomes also depend on the task, so run your own workload with and without the advisor and compare before you commit.